While wiring a hotel concierge agent to an in-house booking tool server, a developer drafts the agent's JSON, types in the server's address, and then looks for a place beside it to paste the access token.

Claude Managed Agents (beta, header `anthropic-beta: managed-agents-2026-04-01`) keeps those two things apart. The booking service is an MCP server, an external tool server the agent connects to. It is declared in `mcp_servers`, a top-level array in the raw HTTP body of `POST /v1/agents`. A declaration gives a `type` of `url`, a `name` and the `url`:

```json
"mcp_servers": [
  { "type": "url", "name": "my-tools", "url": "https://my-mcp-server.example.com/sse" }
]
```

Authentication does not go in this entry. Credentials for that server URL go in a vault, a credential store that the session attaches through `vault_ids` when it is created with `POST /v1/sessions`.